Dmitri, a build engineer, has decided that his plugin's users will keep preferences in a small Markdown file. He now needs to pull a single value out of it from inside the command, without failing when a user never made the file.

The configurable-command template in the marketplace guide of plugin-dev's command-development skill does this for Claude Code slash commands with a short shell pipeline, wrapped in a file-existence check:

```bash
if [ -f ".claude/plugin-name.local.md" ]; then
  VERBOSE=$(grep "^verbose:" .claude/plugin-name.local.md | cut -d: -f2 | tr -d ' ')
fi
```

Here `grep` finds the frontmatter line that begins with `verbose:`, `cut -d: -f2` keeps the part after the colon, and `tr -d ' '` strips spaces. The `if [ -f ... ]` guard means parsing only happens when `.claude/plugin-name.local.md` exists. The template repeats the same pipeline for `color` and `max_results`.